**AutoRFP.ai in the Claude marketplace**

AutoRFP.ai describes itself, in its Claude marketplace listing, as AI RFP software with source-grounded answers. RFP stands for request for proposal, and the listing names two related kinds of document: the DDQ, or due diligence questionnaire, and the security questionnaire. The AutoRFP.ai connector brings a user's live projects of these three kinds into Claude, together with the user's AI library. An AutoRFP.ai account is required to use it.

The listing's one-line summary gives the connector three jobs: "Search your RFP content library, check live project status, and draft with approved answers in Claude." The first two jobs are about finding information, either in the library or in the projects under way. The third is about writing.

Drafting is where the phrase "approved answers" matters. According to the listing, the connector lets users draft with content that their team has already written and approved. It names three occasions for this: answering a security questionnaire, building a proposal section, and replying to a due diligence questionnaire. In each case, the listing says, Claude works from the team's reviewed answers, and it calls the result an "accuracy-first response." That phrase, like "source-grounded answers," is the listing's own description of the product.